Kubernetes projected tokens offer EKS workloads a shorter setup for Claude Workload Identity Federation (WIF), with fewer configuration steps than the AWS STS `GetWebIdentityToken` path. The limit is scope: this path works inside a pod and nowhere else. STS remains the recommended path, and it functions anywhere the workload holds AWS credentials, which covers Lambda, EC2, ECS, and EKS.